**Where to tell Claude for Desktop about MCP servers**

Telling Claude for Desktop which Model Context Protocol (MCP) servers to use means editing a JSON file in the app's `Claude` folder. On Windows that folder is `$env:AppData\Claude`, on Linux `~/.config/Claude`, and on macOS `~/Library/Application Support/Claude`. The file inside is named `claude_desktop_config.json`; create it if it is missing. With VS Code installed, these commands open it on Linux and on Windows:

```bash
code ~/.config/Claude/claude_desktop_config.json
```

```powershell
code $env:AppData\Claude\claude_desktop_config.json
```